Each time the `data-consolidate` skill in the Claude for Manufacturing plugin receives a yes, it adds to a running record in the plant's config profile, the Markdown setup that the plugin's skills read by heading match. That record is placed beneath the ERP scope answers collected at onboarding Step 1, and its heading is `### Approved normalizations`.